The prefix check applies on Claude models with preserved thinking, the feature that decides which earlier thinking blocks a model can use. A block fails the check when anything ahead of it changes, whether that is `system`, `tools` or an earlier message, and the request can then receive a 400 error. For that reason, code should extend a conversation and leave existing content alone. A request that fails with `The block is bound to a different conversation` has hit a preserved thinking error.